**Pull request template: changes to the request builder**

Copy this into any pull request that touches how our editing assistant builds Claude API requests. The target model, Claude Fable 5.1, has preserved thinking: a replayed `thinking` block is valid only if the `system` prompt, the `tools` and the earlier messages match what produced it. A "yes" below needs a redesign or an explanation.

**Does `system` or the first user message gain a value computed per request?** Both places count. Typical culprits:
- the date or time, a token counter or a turn counter
- the working directory or git status
- an account or user line
- memory or instruction files read from disk again each time
- feature flags
- model or client version strings

**Can `tools` on request 2 differ from `tools` on request 1?** Answer yes if the array is derived from live state such as connected MCP servers, plugins, permissions or a feature flag. Answer yes as well if a description or schema contains anything rendered dynamically, for example today's date in a lookup tool's description. The tool names can stay constant and the set still drifts.

**Is anything attached to a user turn for a single request?** A style reminder, a status line or a token count added to the newest turn becomes part of the sent conversation. Removing it on the following request is an edit, and so is rebuilding it with a fresh value.

**Does the change add a mode?** Entering a mode such as plan or read-only must not replace the tool list or the system prompt in place. Withdraw tools with `tool_removal`, offer them again with `tool_addition`, and put the mode's instructions in an appended message.

Reviewer: attach a pair diff of consecutive captured requests from one conversation that exercises the change.